**Optional arguments for local MCP servers in Claude Desktop v19.28495.1**

Claude Desktop v19.28495.1 (2026-12-15) changed how the app calls local MCP (Model Context Protocol) servers. It stopped adding default values for optional arguments that Claude leaves out, because those added values could clear fields or archive records. Server authors were asked to check that their servers apply their own defaults. The risk is concrete: a server that only lists a dry run as its default, without applying it, now acts for real.